**Two ways forward after Claude rejects a large image**

When a Claude Messages request fails because a marked image would have been downsized, a retry can take either of two routes. If exact dimensions matter, rescale the file to the dimensions printed in the error and resend it. Those dimensions keep the aspect ratio and are the biggest that satisfy every model the request names, not just one of them. If resizing turns out to be acceptable for that picture, edit its block so that `oversized_image`, inside `transformations`, is `"downsize"` in place of `"error"`.